An agronomy agent spends the afternoon helping an orchard manager plan spraying dates. Two hours in, the manager mentions that the soil sensors have just come online and asks the agent to use their readings. The sensors are exposed through an MCP server, a service that offers tools to the agent, and this session was started without it. The developer's fallback has been to end the session and open a new one with the extra server.

Claude Managed Agents removed the need for that restart on May 19, 2026. From that date, developers could update the agent's MCP server configuration and its tool configuration for a session that was still active. The developer could therefore add the sensor server, or change which tools the agent had, while the manager continued in the same session.